The gap-surfacer skill of Anthropic's regulatory-legal plugin (claude-for-legal repository) defines three fallbacks for missing configuration. If `## Gap response process` names no triager, assignment stays open. If the policy library names no owner for the affected policy, the gap is logged with `owner: [unassigned]` and the user is told to fill in the Owner column. If no escalation path exists, an overdue material gap is still reported as overdue. For the triager and escalation cases, the user is told to run `/regulatory-legal:cold-start-interview --redo` or edit the plugin's CLAUDE.md.